**Q: How is tfcompat itself tested? I taught it to catch a new kind of break and want to cover it.**

For `tfcompat`, the breaking-change tool in anthropics/terraform-provider-anthropic, the tests run with:

```sh
go test ./...
```

That runs the mutation table in `tfcompattest/toy_test.go` against a small provider in `internal/toy`. Each row of the table is one change paired with the findings it must produce, so add a row for your new class of break. Expect the tests to take about a minute. They need Terraform 1.15.0 or later, and they skip if `terraform` is not on your `PATH`.